`transparency_log_leaf_index` is the field whose absence makes `axt-verify` mark an Access Transparency event as Not logged. The run is not failed for it. Two situations explain a missing index: the organization is not enrolled in Access Transparency, or the event was recorded before the organization's transparency log (beta) was created. An event without an index that is dated after log creation and falls within an enrolled period is not expected. Read the not-logged list in the summary or `--json` output, because the exit status alone will not flag it.